While reviewing board minutes, an internal auditor named Keiko found that the committee responsible for overseeing the financial statements had barely discussed them all year. She needed to judge how serious this was before writing her findings.

Anthropic's finance plugin addresses the case in its audit-support skill. The skill says ineffective entity-level controls, the broad controls that operate at the organizational level, are strong indicators of a material weakness, and it singles out audit committee oversight and tone at the top. It defines a material weakness as a deficiency, or combination of deficiencies, creating a reasonable possibility that a material misstatement of the financial statements will not be prevented or detected on a timely basis. Keiko could therefore evaluate the finding as a possible material weakness. The skill notes that significance and materiality are ultimately assessed by auditors, so qualified financial professionals should review her conclusion.